**A developer keeps coding in Claude Desktop on a personal API key**

Rosa, an engineering manager, locked her team's Claude Code setup to the company's account. Later she notices that one backend developer still runs sessions in the desktop app with an API key he entered long before the change.

Setting `forceLoginMethod` and `forceLoginOrgUUID` only in Claude Code's managed settings leaves this gap. A developer who already uses a Claude API key or a Claude Console account in Claude Desktop can go on running Code tab sessions with it.

To require sign-in with her claude.ai organization, Rosa also deploys `forceLoginOrgUUID`, set to her organization ID, in the Claude Desktop policy. On Windows it belongs in `HKLM`, and the key needs Claude Desktop v1.2581.0 or later. At the app's next launch, Claude Desktop stops using the developer's API key or Console account, unless the policy itself selects the Claude API.